`claims` in the `match` of an `anthropic_federation_rule` pins a Claude API Workload Identity Federation rule to one workload. Useful claims identify the repository, its owner, the branch or environment, and the event that started the run. Claims holding IDs are preferable to names, since someone can reuse a name after a rename or deletion. On GitHub Actions, identify the repository with `repository_id`:

```hcl
match = {
  claims = {
    repository_id       = var.github_repository_id
    repository_owner_id = var.github_repository_owner_id
    ref                 = "refs/heads/main"
    event_name          = "push"
  }
}
```